**Q: Did Anthropic show any sample widgets when it launched Claude's Home Screen widgets? I'm short on ideas.**

Yes, the December 14, 2026 announcement showed four. The meeting prep widget displays what you need to know before your next meeting, with a button to join. A launch countdown counts down to a team's launch and lists the remaining tasks. The store orders widget, on Android, lets you scroll through your store's orders and ask Claude questions about them. The fourth is a retro pickleball scoreboard that tracks wins and losses. Anthropic published the prompt behind each example and said you can start with the same prompts, though your widgets may look different from the ones shown.